**Three test cases for a parser of thinking-related output**

Imagine writing tests for code that consumes Claude API output from a model that uses thinking. One test checks that certain blocks are found in their expected place. Another feeds the same blocks in as a stream. The last one supplies a response that stops early and confirms that the code still behaves sensibly. These cases match the rules for progress updates, a part of Claude's thinking feature that is delivered as blocks. The tests are relevant only for Claude models that write progress updates, since not all of them do.